While sketching a chat assistant for a homework-help site, a front-end developer lists three things she expects to build: a table for conversation history, a worker that executes tool calls, and a loop that keeps calling the model.

The chat-app quickstarts for Claude Managed Agents (beta) show a split that hands all three to the platform. The chat framework renders the chat surface. A managed session, which is a running agent instance within an environment, runs the agent loop server-side. That session holds the transcript, runs tools in a sandbox, and streams events that the front end renders.

She can study this division in any of three apps in the `anthropics/claude-quickstarts` GitHub repository: `managed-agents/chat-sdk` (Vercel's Chat SDK), `managed-agents/assistant-ui` (assistant-ui), or `managed-agents/copilot-kit-ag-ui` (CopilotKit with AG-UI). All three follow the same architecture.